**Asking Claude for a schema that follows tool use best practices**

To get a valid tool calling schema out of Claude, a request needs to point at two attachments. One is the function to be described, for example `get_current_datetime`. The other is Anthropic's documentation on tool use, which lists the best practices. A message along these lines refers to both: "Write a valid JSON schema spec for the purposes of tool calling for this function. Follow the best practices listed in the attached documentation."